No guessing happens when you point Claude for Foundation Models (the beta Swift package for Apple's Foundation Models framework) at a model ID it doesn't ship a constant for. That omission is deliberate: you state what the model accepts, whereas the compiled-in constants already hold the right declarations. Suppose the ID is `claude-experimental-x`, it rejects sampling parameters, and it takes only `low` and `high` effort. You describe that through `ClaudeModel(id:capabilities:)` and hand the result to `ClaudeLanguageModel` as `name:`.

```swift
let model = ClaudeModel(
  id: "claude-experimental-x",
  capabilities: .init(samplingParams: false, effortLevels: [.low, .high])
)
ClaudeLanguageModel(name: model, auth: auth)
```